**Which result field answers your question? A guide to the tool evaluation notebook's output**

In the Claude Cookbook notebook "Tool evaluation" (September 10, 2025, Python, model `claude-sonnet-4-6`), the function `evaluate_single_task` runs an agent on one task and returns a dictionary with nine keys: `prompt`, `expected`, `actual`, `score`, `total_duration`, `tool_calls`, `num_tool_calls`, `summary` and `feedback`. Choose the key by what you need to learn.

**Did the agent get it right?** Read `score`, then compare `expected` with `actual`.

**What did the agent do?** Read `summary`. The evaluator prompt requires the agent to list its steps, name the tools that it used with their order and its reasons, give each tool's inputs and outputs, and explain how those led to the response.

**What should change in the tool definitions?** Read `feedback`, where the agent reviews the tools. It is asked whether names are clear and descriptive, whether parameters are well documented with required and optional ones easy to tell apart, and whether descriptions are accurate. Execution failures and outputs with too many tokens belong here as well. The prompt demands specific, actionable suggestions and the reason each one would help.

**Which tool is slow or called often?** Read `tool_calls`. It maps each tool name to a `count` and a list of `durations`, measured per call with `time.time()`. An illustrative value looks like this:

```python
{"find_order": {"count": 2, "durations": [0.01, 0.03]}}
```

**How much work did the whole task take?** Use `num_tool_calls`, the number of calls across all tools, and `total_duration`, the elapsed seconds for the task.